Pull request #1850 is the reference implementation of SEP-1850, the Model Context Protocol (MCP) process proposal created on 2025-11-20. It placed the canonical instructions for SEPs, the MCP project's proposals, in two files: `seps/README.md` and `docs/community/sep-guidelines.mdx`. The process was updated there to the PR-based workflow with status managed through labels. The SEP-1850 document also acts as an example of the new format, and it is now Final and kept as a historical record.